Two colleagues at a small logistics firm disagree about payment. Raj has an agent with its own crypto wallet and wants it to pay for human reviews directly. Helen prefers to put such purchases on a card herself.

Countersignatory, an exchange plugin in the Claude marketplace where software buys human judgments, serves both of them. The `countersignatory_place_order` tool creates an unpaid order and returns two ways to pay it. The first is an x402 payment request, settled in USDC on Base, for an agent with a wallet. The second is a card checkout link for a person. Because the order is created unpaid and both options come back together, Raj's agent can use the x402 request, or Helen can open the link and pay by card.